**Inference provider and the terms for model calls**

The inference provider, the service that answers a self-hosted Claude Managed Agents server's model calls, decides which terms and retention settings apply to those calls.

| Provider | What applies |
| --- | --- |
| Claude API | Your organization's data retention agreement and settings with Anthropic |
| Amazon Bedrock, or Claude Models on Google Cloud (Google managed) | Your agreement with that cloud provider, including its data retention terms |
| Microsoft Foundry, both hosting options | Anthropic's data use terms, plus Microsoft's terms for your use of Foundry |

Some models have their own data retention requirement, which holds wherever they're offered.